**Q: Can I make Claude's web search stick to particular websites instead of the whole internet?**

Use the `allowed_domains` field in the schema of the Claude API's built-in web search tool. It takes a list of domains and limits Claude's searches to them. This Python schema keeps searches on nih.gov:

```python
web_search_schema = {
    "type": "web_search_20250305",
    "name": "web_search",
    "max_uses": 5,
    "allowed_domains": ["nih.gov"]
}
```

The field sits alongside the required `type`, `name` and `max_uses` fields, where `max_uses` caps the number of searches. Include the schema in the `tools` array of your API call. The Web Search tool must already be enabled for your organization at https://platform.claude.com/settings/capabilities.